The **Changes** card in the session details panel of the Claude Desktop Code tab lists a session's pull request after you open one, together with the status of its CI checks. The **⋯** menu beside the pull request's title offers **Auto-fix**, which has Claude fix failing checks, and **Merge when ready**, which turns on GitHub's auto-merge. If you have the earlier Code tab layout, click **CI** on the session's status bar once the session has a pull request.